The `$server` shell variable holds the name of the server's Deployment during a Kubernetes rollback of self-hosted Claude Managed Agents. It is filled by selecting on the `anthropic.com/role=server` label in the `cma-server` namespace:

```bash
server=$(kubectl -n cma-server get deployment -l anthropic.com/role=server -o jsonpath='{.items[*].metadata.name}')
echo "$server"
```

If the output is empty, check that `kubectl` points to the right cluster.